Skill revision during a task is a strength of Claude Fable 5. A skill is a reusable set of instructions for an agent, and Claude Fable 5 does a good job of updating one as it works, drawing on what it learns from the task in front of it. This matters when refactoring, because skills developed for prior models are often too prescriptive for Claude Fable 5 and can degrade its output quality.